**Q: What operational commitments should I warn our security lead about before we accept the Enterprise Frontier Safeguards terms?**

Before acceptance, Anthropic's Verification Portal (portal.anthropic.com) can ask you to confirm that your company will meet these requirements for Enterprise Frontier Safeguards, which is in beta:

- Respond to Anthropic's alerts within 48 hours, and report back within 7 days.
- Use phishing-resistant multi-factor authentication.
- For **Internal use** (only your team uses Claude), separate traffic with workspaces within 2 weeks.
- For **Customer use** (outside people use your product or service), separate traffic with user profiles before you serve customers.

If it's unclear what a requirement covers, ask your Anthropic account team or Anthropic support before accepting.